Draft price lists at a furniture wholesaler are meant to stay on the shared drive. Today a developer finds out that someone uploaded one to claude.ai only when a colleague mentions it, and she wants to stop such uploads as they happen.

File checks, a beta part of Inference hooks for Claude Enterprise organizations, address this. With **Check files** on, the `file` event fires for a file that a file check covers, before the file is stored. The wholesaler's AI security server, an HTTPS service it operates, returns an allow or deny verdict. The server gets the file's metadata and sensitivity labels, and gets the whole file only if an Owner turns on **Send file content**.

Coverage is partial. File checks run on Anthropic's servers, but they cover only some uploads on claude.ai, so she can't count on seeing every upload.